Building a booking site for a yoga studio, a freelancer wants live classes to open with camera and sound available and no password, but the options object comes after two arguments she has no values for.

The complete `VideoCall` example in the Zoom plugin's React hooks reference (anthropics/knowledge-work-plugins, `partner-built/zoom-plugin`) handles this case. The component takes three string props, `topic`, `token` and `userName`, and passes them to `useSession`, the `@zoom/videosdk-react` hook that manages a session's lifecycle:

```tsx
const { isInSession, isLoading, isError, error } = useSession(
  topic,
  token,
  userName,
  undefined, // no password
  undefined, // default idle timeout
  {
    disableVideo: false,
    disableAudio: false,
  }
);
```

The fourth argument is the optional session password and the fifth is the optional idle timeout. Passing `undefined` for each means no password and the default timeout, and it keeps the options object in sixth position. Here `topic` is the session topic or ID, and `token` is a JWT.